A university lab technician looks after shared Linux workstations and a few Windows desktops. Several students run Claude Code on each, and he wants to know where each person's saved login sits and who can open it.

Claude Code uses a file called `.credentials.json` on both systems. Under Linux the path is `~/.claude/.credentials.json`, and the file has mode `0600`. Under Windows the path is `%USERPROFILE%\.claude\.credentials.json`. The Windows file inherits the access controls of the user profile directory, which by default restricts it to that user's account.

So on Linux he checks the file mode, and on Windows he checks the permissions on the profile directory, since the file takes its protection from there. If a student has set the `CLAUDE_CONFIG_DIR` environment variable, Claude Code keeps the file under that directory instead of these paths.